# Worked example: choosing a channel-name prefix for Claude Tag on-call

An Owner is setting up Claude Tag on-call (Team and Enterprise plans) at `claude.ai/oncall`. The page shows setup cards for tasks like connecting monitoring and alerting tools, granting repositories, and picking Slack channels. Only one thing is mandatory: adding a Slack channel or a channel-name prefix. The team opens a fresh channel for each incident, so the Owner decides on a prefix, a string that makes Claude join channels with matching names automatically.

Candidates are checked against the rules. A prefix has 3 to 79 characters, starts with a letter or number, and contains only lowercase letters, numbers, hyphens, periods, and underscores.

| Candidate | Verdict |
|---|---|
| `incident-*` | Invalid, since names are matched literally and wildcards aren't accepted |
| `Incident-` | Invalid because of the uppercase letter |
| `-incident` | Invalid, as a hyphen can't come first |
| `in` | Invalid at only two characters |
| `incident-` | Valid |

The Owner adds `incident-` and clicks **Done** at the top of the page to exit setup.

Suppose 25 public channels already match. Because an Owner added the prefix at `claude.ai/oncall`, Claude joins existing matches too, up to a limit of 20.

The next week an engineer creates the public channel `incident-checkout` in the middle of an outage, and Claude arrives with no invitation. Renaming a public channel to `incident-search` has the same effect. A private `incident-billing` channel stays without Claude, and so does a matching channel shared with another organization, because a prefix never adds Claude to those.